Anthropic stock scams have several warning signs that call for special caution. One is unsolicited contact offering Anthropic shares through email, social media or messaging apps. Another is a claim of "exclusive" or "limited-time" access to Anthropic stock. Pressure to invest quickly is a third. Anthropic also flags requests for payment by cryptocurrency, wire transfer or other methods that are hard to trace.